**Q: Someone told me the proposal-builder skill deliberately leaves out the mission statement and the "why choose us" page. Is that so, and why?**

That is accurate. The proposal-builder skill in Anthropic's Small Business plugin tells Claude to avoid standard proposal padding: no mission statement, no "why choose us" section and no stock photos of handshakes. Its reasoning is that small-business owners win on being clear and being responsive, and a padded document undercuts both. The skill also calls for plain language throughout, since these owners sell to people who are reading on a phone between jobs.